`PrivateNote` is the QuickBooks field that marks bank-feed transactions, according to the QuickBooks reference of the month-end-prep skill in Anthropic's small-business plugin. On those transactions it is set to "bank feed" or similar. Manual entries, for their part, often lack a memo. The reference says that neither trait is a signal of a problem on its own, though it helps explain why a transaction might lack a receipt.